`model` is a YAML frontmatter field that specifies the model that executes a Claude Code slash command. It is a string, one of `sonnet`, `opus` or `haiku`, and by default it inherits from the conversation. The command-development skill in Anthropic's plugin-dev plugin suggests `haiku` for fast, simple commands, `sonnet` for standard workflows and `opus` for complex analysis.

```yaml
---
model: haiku
---
```